**Anthropic PHP SDK 1.4.0**

Version 1.4.0 of the Anthropic PHP SDK, released on 2026-11-02, added generally available (GA) methods for analytics, spend limits and RBAC (role-based access control). It also added `user_profile_id` to External Keys and to Workspaces. Two session error types were introduced in the release as well: `tool_use_limit_reached_error` and `compaction_limit_reached_error`.